The `k12-lesson-differentiation` skill from Anthropic includes a rule for total failure during its output step: "If making the documents fails entirely, say so — don't silently fall back to chat." Claude is therefore told to report the problem to the teacher when the differentiation plan and the three tier documents cannot be made. The skill also asks that errors be stated in teacher language, so the message says the documents couldn't be made and does not mention a script or JSON.